A study endpoint, in the FDA clinical protocol template carried by the clinical-trial-protocol skill in Anthropic's anthropics/healthcare repository, is "a specific measurement or observation to assess the effect of the study variable (study intervention)." The study intervention is the drug, biologic or device being tested. According to the template, endpoints should be prioritized and should correspond to the study objectives and the hypotheses being tested.